A security reviewer asks whether a Windows sandbox is guaranteed to keep commands away from other services listening on the same machine.

For the experimental MXC backend of the Anthropic Sandbox Runtime (srt), the README answers that loopback with a proxy is "closed by measurement, not by promise." Loopback is the machine's connection to itself. MXC 1.0 refuses a host proxy unless `ingress.default` is `allow`, and a proxy without an app identity also needs host loopback allowed.

The README reports what happened on Windows 11 25H2 (build 26200.9711). There, that request still admitted no inbound connection, from loopback or the LAN, and it blocked outbound connections to loopback ports other than the proxy's. MXC documents no guarantee of either result. The reviewer should record both as behavior measured on that build, with no documented guarantee behind them.